**Matching production betas when probing preserved thinking**

Production traffic may carry beta values of its own, and a test of preserved thinking (the binding of thinking blocks to prior history on models such as Claude Sonnet 5.5) can include them. The Python probe `drop_block_probe.py` accepts them through `--beta <value>`. One beta never has to be passed by hand, because the probe includes it on every request: `thinking-binding-controls-2026-08-01`. For that reason the plain command suffices on the Claude API:

```text
python3 shared/preserved-thinking-migration/drop_block_probe.py --self-test --model <the target model id> --yes
```